**Q: Our default domain policy for the built-in browser in Claude Desktop is `block`. Does the blocked domains list matter at all in that setup?**

It does from Claude Desktop v19.9903.0 (2026-12-10) onward. Two managed configuration keys are involved. `builtinBrowserDefaultDomainPolicy` sets the default domain policy for the built-in browser, and `builtinBrowserBlockedDomains` holds the domains that are blocked. The v19.9903.0 release changed `builtinBrowserBlockedDomains` so that it also applied when `builtinBrowserDefaultDomainPolicy` is `block`.

If you were treating the blocked list as inactive under a `block` default, that assumption is outdated for computers on v19.9903.0 or later. Read through the entries in `builtinBrowserBlockedDomains`, since they take effect with your `block` policy on those versions.